**My recovery logic: after a history edit on Claude Haiku 5.5, escalate to Claude Opus 5.5, since Opus didn't write those thinking blocks and shouldn't validate them. Sound plan?**

The premise is wrong. Under preserved thinking on the Claude API, a model that reads another model's thinking block runs the prefix check on it too, meaning that it verifies the conversation before the block is unchanged. Claude Opus 5.5 reads Claude Haiku 5.5's blocks, so it judges them against your edited history. Observed on 2026-10-14, a Claude Haiku 5.5 block replayed to Claude Opus 5.5 after an edit to the first user message was dropped as `prefix_binding_mismatch`. Moving a conversation up does not clear an edit made before the switch.